**Our router step must always produce a tool call, so we set `tool_choice` to `any`. What happens once thinking gets added to that request?**

The outcome on the Claude API depends on the kind of thinking. With extended thinking, which is deprecated, the forcing values `any` and `tool` both return a 400 error. With adaptive thinking the request works, but the response starts directly with the tool call and has no thinking block, so your router gets its call without any reasoning ahead of it.

Check the model too. Some Claude models don't support forced tool use, and they reject it on every request, so switching to adaptive thinking won't make `any` or `tool` work on those models.